**`external_storage.recovered`: usual timing and odd sequences**

`external_storage.recovered` tells a Claude API organization webhook endpoint (beta) that a customer-owned storage bucket passed a check again. It usually arrives within minutes of the next daily check that passes. The event can show up with no `external_storage.failed` ahead of it, because the failure event can be missed. The reverse gap exists as well: when a recovery event is missed, the endpoint might receive `external_storage.failed` twice in a row.